Worried about losing hours of work when money runs out, the developer of a genealogy app wrote a routine that copies the agent's files elsewhere every few minutes. He assumed that hitting a spending cap would destroy the job.

In Claude Managed Agents (beta), reaching a session budget does not terminate the session. The budget is a hard ceiling on list cost, meaning consumption priced at public list rates. When it is reached, the session pauses and goes idle with a `stop_reason` of `budget_reached`. Its history and sandbox are preserved like those of any other idle session.

To continue the family-tree research, change or remove the budget with a session update. An accepted update automatically resumes the work that the budget paused. A new `max_list_cost` must be strictly greater than the list cost already consumed. While the session is at its cap, a `user.message` is rejected with a 400 error.